**Task `status` values in the MCP Tasks extension**

`status` is the field of a `Task` that reports where an asynchronous request stands under SEP-2663, the Model Context Protocol (MCP) Tasks Extension proposal (created 2026-04-27, status Final). It takes one of five values. `working` says the request is currently being processed, and `cancelled` says the request was cancelled before completion. The other three are `input_required`, `completed` and `failed`. In TypeScript:

```typescript
status: "working" | "input_required" | "completed" | "cancelled" | "failed";
```

SEP-2663 is a historical record of the design as accepted, and the current MCP specification is authoritative.